An agent that plans wedding seating charts makes many tool calls per case, so its eval is costly and runs while the developer sits in meetings. One morning, requests were slow and failing from the first minute, and nobody noticed until the pass had finished.

A canary would have caught it. In eval hill-climbing (`/claude-api hillclimb`), where a Claude-powered app is changed and re-scored on a fixed eval each round, a canary is a run of one case made before an unattended or expensive pass. Its error and latency profile is compared with that of the baseline, the run taken before any changes.

If the profile is degraded, for example the case times out or takes far longer than it did at baseline, the round is held rather than burned. The check costs one case, while the pass costs all of them.